Marta runs an internal tool for her logistics team, and she wants a dropdown where each operator chooses how much freedom the coding agent gets. Her first draft lists made-up levels such as "strict" and "relaxed", with no clear mapping to anything real.

Her tool is built on the Python Agent SDK (`claude-agent-sdk`), which already defines the list she needs. `PermissionMode` is a `Literal` type that controls tool execution, and it has exactly six values: `"default"`, `"acceptEdits"`, `"plan"`, `"dontAsk"`, `"bypassPermissions"` and `"auto"`. She can fill the dropdown with those strings and pass the selected one as `permission_mode` in `ClaudeAgentOptions`. She should flag `"bypassPermissions"` as one to use with caution, since it bypasses most permission checks.

```python
from claude_agent_sdk import ClaudeAgentOptions

MODES = ["default", "acceptEdits", "plan", "dontAsk", "bypassPermissions", "auto"]

options = ClaudeAgentOptions(permission_mode=MODES[0])
```